Retry code asks two questions of a Claude refusal: is there a credit to claim, and can the unfinished answer be carried on? With the Messages API beta `fallback-credit-2026-07-01`, both answers sit in `stop_details` when its `type` is `"refusal"`. The credit is `fallback_credit_token`, which you send back as the retry's `fallback_credit_token` parameter. Whether continuation is possible is shown by `fallback_has_prefill_claim`. Plan for the token to be absent at times, since retrying without it can repeat server tool runs along with their charges.